Public visibility gets a repository cloned, but it does not get commits pushed. In a Claude Managed Agents (beta) session with no GitHub token on the mounted repository, an agent fixing a typo in a public project can edit the file and commit in its clone, and then `git push` fails. To make the push possible, create the session with a GitHub token in the `authorization_token` field of the `github_repository` resource.